The model picker in Claude's voice mode lets people on paid plans change the model behind a spoken conversation. On those plans, voice conversations can run on the more capable Opus and Sonnet models in addition to the quicker Haiku model. The model you already use for text chat carries over as the default, and you can switch mid-conversation as things get more complex.